An agent loop often produces guidance that is useful for the next step and stale by the step after it, for example a notice that a shell just exited with an error. An ordinary mid-conversation system message would be delivered again on every later request. The Claude Messages API has a beta feature for this case, in which the instruction reaches the model for a single turn and then stays in the history at no token cost. It is called a turn-scoped system message. A request creates one by setting `"clear_at": "next_user_message"` on a system-role message and sending the beta header `mid-conversation-system-clear-at-2026-08-21`.